**Logging out brought the prompt back**

A mobile developer who authenticates with a token variable signs out of Claude Code every evening out of habit. Each morning he has to approve his organization's settings again, although the administrator changed nothing.

His logout is the reason. When the fetch of server-managed settings (central configuration for Claude for Teams and Claude for Enterprise) uses a credential such as an API key or `CLAUDE_CODE_OAUTH_TOKEN`, Claude Code keeps one approval together with the cached copy of the settings in the configuration directory. Both of these delete that cached copy:

```text
/logout
claude auth logout
```

After either one, the security approval dialog appears again. It also returns when the settings that require approval change. Skipping the nightly logout keeps the approval until such a change arrives.